A platform lead is drawing an architecture diagram and needs to mark where code gets processed when his team uses Claude Code, the Code tab of the Claude Desktop app. He assumes that running the work on the company's own servers would take Anthropic's API out of the picture.

The location depends on the session type, a session being one conversation in the Code tab. In a local session, Claude Code processes code locally. In a cloud session, it processes code on Anthropic-managed infrastructure, unless the organization routes cloud sessions to a self-hosted environment.

His assumption needs correcting, though. Cloud sessions send conversations and code context to Anthropic's API for processing, and this holds in a self-hosted environment too. The diagram keeps an arrow from every cloud session to Anthropic's API.